An album-captioning tool for portrait photographers raises one alert for a bad credential and a different alert for a billing refusal. After a studio stops working with the tool, both alerts fire in a jumble, and the developer hunts for a pattern that isn't there.

The tool uses linked billing, a Claude Platform OAuth beta in which a connection ties a customer's Claude organization to one of your user profiles. After a connection ends, each Claude API request with its access token can return a 401 `authentication_error` or a 403 `user_profile_billing_not_authorized`, in no fixed order.

Make the handler expect both errors for an ended connection. A 401 alone proves little, since expired and refreshed tokens cause it too. On a 401, link the customer again only if the profile shows **Unlinked**, you hold no refresh token, or the refresh returns `invalid_grant`.